# Code review: a Claude streaming loop with no plan for interruptions

**Submitted code** (Anthropic Python SDK, Claude Platform Messages API; `...` stands for the `model`, `max_tokens` and `messages` arguments):

```python
with client.messages.stream(...) as stream:
    for text in stream.text_stream:
        print(text)
```

The author's note says the app counts a reply as successful when the HTTP status is 200.

**Comment 1: the status check proves too little.** The API returns 200 the moment a stream starts, before any text has arrived. An interruption halfway through never shows up in the status, so the code has to catch the errors instead.

**Comment 2: nothing is saved.** Streams are occasionally interrupted, for instance when the connection drops or when the API sends an error event during high usage. Collecting the text in a variable lets the app leave it on screen and ask Claude to finish the reply.

**Comment 3: catch two errors.** `anthropic.APIError` is raised by an error event or by a request that fails before streaming starts. `httpx2.TransportError` is raised by a dropped connection. Check the SDK version before importing: `httpx2` installs with version 1.0 and later, and earlier versions use `httpx`.

**Comment 4: the output is broken up.** A bare `print(text)` puts a newline after every piece. Pass `end=""` so the pieces run together as one reply, and `flush=True` so they appear immediately.

**Revised code:**

```python
import anthropic
import httpx2

client = anthropic.Anthropic()
partial = ""

try:
    with client.messages.stream(...) as stream:
        for text in stream.text_stream:
            partial += text
            print(text, end="", flush=True)
except (anthropic.APIError, httpx2.TransportError) as error:
    print(f"\n[interrupted: {error}]")
```